A small team runs a recipe-site editing agent on Claude Managed Agents (beta), with a self-hosted sandbox served by the `ant` CLI worker. They now want the agent to call their own nutrition calculator, and they have spent an afternoon looking for a place to plug the function into that command-line worker.

No such place exists. The calculator would be a custom tool, which is a tool run by the team's own code, and the `ant` CLI worker cannot register a custom tool implementation. Among the prebuilt workers, only the SDK worker serves custom tools. That worker is `EnvironmentWorker`, available in the Python, TypeScript and Go SDKs. The team switches to it, declares the calculator as a `custom` entry in the agent's `tools`, and passes the implementation through the worker's `tools` factory (`ToolsFunc` in Go) next to the built-in toolset.